**Troubleshooting Audio and Captions in QuickDesign Seedance Videos**

These symptoms, causes and fixes follow the QuickDesign skill's reference file `no-music-no-subtitles.md` in the anthropics/claude-plugins-community repository. They concern Seedance reference-to-video (R2V), which QuickDesign's README lists under Seedance 2.0, as used for UGC (user-generated-content style) videos.

**Music plays under the voiceover, or captions nobody requested are burned into the frame.** The skill describes both as Seedance R2V defaults. The model adds a music track beneath the speech, and prompts with quoted speech lead it to burn hallucinated subtitles into the pixels. In the authors' view, each one kills the authentic creator vibe. The fix is to add these sentences to the prompt:

```
No music score. No subtitles or on-screen text.
```

**The background sound feels staged.** Check whether the prompt lists ambient sounds to keep, for instance café chatter, dish clatter, footsteps, street noise or an espresso machine. The skill says Seedance treats such a list as a script. Since the model generates natural ambient sound unprompted, the advice is to leave the list out and not to expand the two sentences.

**The first segment is clean but a later one has music or subtitles.** Voice continuity through `--reference-audio` does not carry the suppression between segments. In a multi-segment video, every segment's prompt needs both sentences.

**The user wanted music or captions and got neither.** The skill tells Claude to skip the sentences only on an explicit request. Phrases such as "cinematic score", "with a beat" or "müzikli" count as asking for music, and "TikTok-style text overlay", "with subtitles" or "altyazılı" count as asking for burned captions.